Tomasz, a contractor cleaning up an architecture firm's admin tooling, copied the line that attaches a workspace to one of the organization's rules, swapped the method name, and expected it to detach the workspace. A reviewer flagged the line, because it still passed the rule's ID first.

In the Anthropic TypeScript SDK, detaching a workspace from a federation rule is the beta method `client.beta.organization.federation.rules.workspaces.remove`. Its first argument is the workspace ID. The sibling methods `list` and `add` start with the federation rule ID, which is why the copied line was wrong. `remove` calls DELETE /v1/organizations/federation_rules/{federation_rule_id}/workspaces/{workspace_id} and returns a `WorkspaceRemoveResponse`.

```ts
const ws = client.beta.organization.federation.rules.workspaces;
await ws.add(federationRuleID, { ...addParams });  // rule ID first
await ws.remove(workspaceID, { ...removeParams }); // workspace ID first
```

The second argument in each call is a params object holding that request's parameters, and `client` is the SDK client.